Rosa advises families on their savings. Her week is full of client meetings, follow-up notes and new inquiries, and the details she needs are spread across several systems. She wants help that works from her current records.

The plugin for her is claude-for-financial-advisors, found in Anthropic's anthropics/financial-services repository (Claude for Financial Services). It covers advisor workflows: meeting prep and follow-up, compliance pre-check, prospect intake, rebalance review, and alts and estate briefs. It works on live data from the advisor's CRM, portfolio, planning and estate platforms, which fits Rosa's wish to use what is in her systems.

In Claude Cowork she can open **Settings → Plugins → Add plugin**, paste `https://github.com/anthropics/financial-services`, and pick plugins from the marketplace list. Nothing in the repository constitutes investment, legal, tax or accounting advice, and Rosa remains responsible for verifying outputs.